Keeping real estate checklists moving through Claude involves tools named for each step. Completing work is covered by `complete_transaction_task` and `complete_buyer_offer_task`, and exemptions by `approve_task_exemption`. Setting up checklists and their tasks falls to `add_transaction_checklist`, `add_transaction_checklists`, `create_transaction_checklist_task` and `apply_buyer_offer_checklist_template`, while `delete_transaction_checklist` covers removal. The plugin whose claude.com marketplace listing includes these eight tools is BoldTrail BackOffice.